**Claude Managed Agents**

Claude Managed Agents is Anthropic's hosted runtime for agents that keep state and use tools. Anthropic takes care of three things on the developer's behalf: the sandbox the agent works in, the execution of its tools, and context management. A developer who needs full control over the agent loop and over deployment should use the Claude Agent SDK instead.